**Q: Memory's on by default in a scaffolded commerce agent?**

Yes. The last of the twelve interview questions in `/scaffold-commerce-agent`, a command in the commerce-builder Claude Code plugin, asks whether v1 has memory. Your answer sets `enable_memory`, and skipping the question leaves it on.

Two related settings are left alone unless you ask for a change. `memory_retention_days` and `memory_blocked_patterns` keep their defaults unless you name values for them. Both belong to `BaseAgentConfig`, defined in `commerce-common/commerce_common/config.py` in the `anthropics/commerce-agents` repository.